**`rejected your token` and related messages in Claude Code**

`rejected your token`, `rejected your sign-in`, `refused access to this repository`, `refused git's saved`, and `refused your saved sign-in` are messages from Claude Code's `/ship` and `/steward` commands on GitLab, Bitbucket, or Azure DevOps. Each means that Claude can't see a check or a comment, either when `/ship` starts or during a watch, which is Claude's ongoing work on the pull request. Replace your saved token by following the steps printed under the message; typing `/steward` also brings those steps up. Afterward, retype whichever `/ship` or `/steward` command first printed the message, with the arguments you gave it.